**Java dev here. What's the fully qualified class to import for building a create-agent request with Claude Managed Agents on Amazon Bedrock? A colleague on .NET needs theirs too.**

In Java, the parameter type for creating an agent is `com.anthropic.models.beta.bedrock.agents.BedrockAgentCreateParams`. Your colleague's C# equivalent is `Anthropic.Models.Beta.Bedrock.Agents.BedrockAgentCreateParams`. The Go SDK names it differently: `anthropic.BetaBedrockAgentNewParams`.

These types belong to the resources for Claude Managed Agents on Amazon Bedrock, which is in beta, and they show the fields of the request. Two fields to look for are the model, which takes an inference profile ID, and the execution identity (`executionIdentity` in Java, `ExecutionIdentity` in C# and Go), which Amazon Bedrock requires.